The MongoDB Atlas plugin for Claude lists tools for access lists and database users, and a separate group for organizations and projects.

Access and database users:

```
atlas-create-access-list
atlas-inspect-access-list
atlas-create-db-user
atlas-list-db-users
```

Organizations and projects:

```
atlas-list-orgs
atlas-list-projects
atlas-create-project
```

Managing database users and IP access lists is part of the plugin's Atlas infrastructure feature, which also inspects cluster metadata across a user's projects and organizations.